A chord in Claude Code keybindings is a sequence of keystrokes, written in `~/.claude/keybindings.json` with spaces between them:

```text
ctrl+k ctrl+s   Press Ctrl+K, release, then Ctrl+S
```

Chords have a time limit. Every keystroke has to follow the previous one within 3 seconds. After a longer pause, Claude Code cancels the chord and displays a brief notice that it did so.